Single sign-on and managed devices with malware protection are the two controls that an organization adds when it goes beyond Red Team Access. The Red Team list still applies in full, so the applicant also attests to background checks, outbound network controls, organization-controlled devices, company-domain accounts, phishing-resistant multi-factor authentication (MFA), and API key replacement at least every seven days. Together these form the security attestation for Specialized Access, the Cyber Verification Program (CVP) tier for using Claude to red team systemically important infrastructure.